**Diagnosing sparse notes from a tool-using agent**

Fewer between-call notes than expected from Claude Opus 5.6 or Claude Sonnet 5.5 on the Claude API can have two documented causes worth checking. Is effort set high? Has the agent been chaining tool calls for a long stretch? Either one makes these models, and the others that support the feature, write such notes less often. An empty block is a separate matter, since the default `display` value of `"omitted"` returns no text. The notes in question are progress updates, a beta feature.